**Q: What happens in a claude-for-legal feature risk assessment if the feature processes new data or brings in a new AI vendor?**

Each case has its own handoff in the `feature-risk-assessment` skill of Anthropic's `product-legal` plugin. For new data collection or processing, the skill hands off to privacy to produce a PIA, the privacy assessment of the feature:

```
/privacy-legal:pia-generation [feature]
```

The risk section of the feature risk assessment (FRA) will likely overlap with the PIA's. The skill flags that overlap so work isn't duplicated, but both documents need to exist.

For a new AI vendor, it runs the vendor review, unless that was already done during the launch review:

```
/ai-governance-legal:vendor-ai-review [vendor agreement]
```